**When an MCP server has to be stateful**

Third-party tokens need a place to be kept after a user authorizes access to an outside service, and in the Model Context Protocol (MCP) that place is the MCP server, never the client. Storing and managing the tokens is the server's job, so a server that holds them cannot be stateless. The 2026-07-28 MCP specification lists this among the critical security requirements for external authorization, in which the server obtains tokens through URL mode elicitation, a request that sends the user to an external URL.